**Committing per-directory skills**

Per-directory skills in Claude Code, the skills kept in a subdirectory's `.claude/skills/` folder, should be committed next to the code of the area they describe. Anyone who clones the repository then gets them. The layout follows the shape of the codebase: a monorepo can have one set of skills for each package, while a large single-tree codebase has one set for each subsystem, such as `src/db/.claude/skills/`.